Closing sensitive files and apps is a step to take before letting Claude operate a computer. Whatever is showing on the screen or in a permitted app is visible to Claude, whether it is a sensitive document, personal data, or another person's private information. The reason is that Claude navigates by taking screenshots during computer use, the Claude Desktop beta for Claude Cowork and Claude Code (Pro, Max, and Ultra plans; macOS and Windows). Apps holding confidential information call for particular care.